Months ago, a site reliability engineer added `CLAUDE_CODE_DISABLE_EXPERIMENTAL_BETAS=1` to the shared shell profile on her team's build machines. Now she can't work out why Claude Code on those machines never has its unattended actions checked by the server.

That variable is the likely reason. Claude Code's auto mode can use server-side classifier review, asking the server to check actions as part of the session's model requests. Before February 16, 2027, Claude Code stops asking the server when `CLAUDE_CODE_DISABLE_EXPERIMENTAL_BETAS=1` is set and `CLAUDE_CODE_AUTO_MODE_SERVER` is left unset, apart from some documented exceptions for disabling pre-release capabilities.

The date matters for her planning. To keep auto mode working from February 16, 2027, she needs Claude Code v2.1.345 or later and should check that sessions use server-side review. Otherwise, actions that auto mode would check can produce a permission prompt or a denial.